Before building an aquarium-care chatbot, a developer wants the smallest possible Python test proving that his AWS account can reach Claude. He has AWS credentials and a Claude workspace, and he'd rather not hard-code account details in the script.

Claude Platform on AWS, the Anthropic-operated service that signs requests with AWS credentials, has a Python client named `AnthropicAWS`. It installs with `pip install -U "anthropic[aws]"`, and a complete first call is short:

```python
from anthropic import AnthropicAWS

client = AnthropicAWS()
client.messages.create(
    model="claude-opus-5-6",
    max_tokens=1024,
    messages=[{"role": "user", "content": "Hello"}],
)
```

The empty parentheses keep account details out of the file: built with no arguments, `AnthropicAWS()` reads the region from `AWS_REGION` and the workspace ID from `ANTHROPIC_AWS_WORKSPACE_ID`. Both are required and neither has a default, so there is no `us-east-1` fallback. The model ID is the bare `claude-opus-5-6`, without Amazon Bedrock's `anthropic.` prefix.